The Claude Cookbook guide "Cost Optimization on the Claude API" addresses a common situation: a product built on AI grows, and its token costs become unsustainable. The guide advises against two responses, downgrading the models and shrinking the scope of the AI use cases. Its recommendation is to optimize the architecture around the model in order to reach the Pareto frontier of intelligence and cost.